A developer who wants to finish work faster may need a tool that grasps how a project fits together, changes files directly, executes commands, and connects to the existing development setup. Those four abilities describe Claude Code, the agentic coding tool from Anthropic. It is called agentic because it takes actions toward a goal itself, reading code and making edits rather than only answering questions about them.